A home directory mounted `noexec` on the remote host is one reason why the install step of a Claude Desktop SSH remote session might print no result. The SSH connection has already succeeded by that point, and the failure comes while the app sets up the host. Selecting **View details** on the error card reveals the code for a missing install result, which is `[NO_INSTALL_RESULT]`.